**Q: Building a slim image for an SDK-based self-hosted worker. Does the language I pick change what I need to install?**

It does. For Claude Managed Agents (beta), the host requirements differ by SDK.

The TypeScript SDK worker needs `unzip` and `tar` available on the `PATH`, along with Node.js 22 or later. The Python and Go SDK workers need no additional binaries, since they extract archives with their standard libraries.

A quick check for a TypeScript image:

```bash
command -v unzip tar
node --version   # must be 22 or later
```

Whichever language you choose, the base requirement for all workers still holds: a Linux or macOS host with `/bin/bash` at exactly that path.